**Years of OAuth integrations have taught me that providers hand over an authorization flow and leave the markup to me. Same story with Linked billing on Claude Platform?**

Not for the button. Anthropic publishes the HTML and CSS for the "Link your Claude organization" button, and you can find both in the buttons part of its OAuth apps documentation. That button belongs to Linked billing, the feature that lets your app bill Claude API requests to a customer's own Claude organization.

The approval screens aren't yours to build either. Customers approve your app, set any spend cap for it, and unlink it on Anthropic's pages rather than in your product.

Keep in mind that Claude Platform OAuth is a Beta Service. It is prerelease software that can change and might not suit production use.